**My Java builder calls both `apiKey(...)` and `fromEnv()`. Does the order decide which credential Claude receives?**

Order makes no difference in the Anthropic Java SDK v3, which uses API version `2026-10-21`. When you set a credential on the builder through `apiKey`, `authToken` or `configurationProvider`, it is the only one. Whether `fromEnv()` runs before or after that call, it takes no credential from the environment or from a profile on disk.

Your caution fits v2, where a key or token discovered by `fromEnv()` could be sent in addition to yours, or in its place. If you actually want v3 to pick up a credential from the environment, set none on the builder and let `fromEnv()` find it.